Logging Claude's browser calls in TypeScript requires a method in your driver subclass that wraps the parent call, and for the Anthropic TypeScript SDK's beta browser toolset that method is `execute`. Its types come from two paths: `@anthropic-ai/sdk/resources/beta` exports `BetaBrowserMemberName` and `BetaBrowserMemberInput`, while `@anthropic-ai/sdk/helpers/beta/toolsets` exports `BetaToolsetCallContext`. The logger `log` is yours to provide.

```typescript
protected override async execute(
  ctx: BetaToolsetCallContext,
  name: BetaBrowserMemberName,
  input: BetaBrowserMemberInput
) {
  const started = performance.now();
  const result = await super.execute(ctx, name, input);
  log.info(`${ctx.toolUse?.id ?? "-"} ${name} ${Math.round(performance.now() - started)}ms`);
  return result;
}
```